# Retrospective: the channel that kept its Claude Tag Bundle

**Summary.** An administrator removed the Support tools Bundle from a Slack channel, yet Claude continued to use those tools there. A Bundle is a named set of access with optional instructions for Claude, and each attachment to a channel or workspace is a Bundle target. The work used the Python SDK and the Claude Tag API (beta, Claude Enterprise organizations only).

**What was run.**

```python
import anthropic

client = anthropic.Anthropic()

deleted_target = client.beta.organization.claude_tag.bundles.targets.delete(
    "btgt_011CZkZpBv9yQd6wKhAr8MnU1CZkZwPd5fSj8tMxUr3ZcH",
    bundle_id="capp_011CZkZjLP1cWxj5EtMmdgbq",
)

print(deleted_target.bundle_target_id)
```

The call succeeded and printed the target's ID.

**Cause.** Deleting a Bundle target removes exactly one attachment. Support tools had a second target on the channel's workspace, and a workspace attachment reaches the workspace's channels. Claude's access survived through that route.

**A possibility ruled out.** After a detach, Claude Tag tells running sessions in the channel or workspace that their access changed, but such sessions might still hold the Bundle's plugins and instructions. That could explain leftovers in an old session. Here a newly started session also had the access, which pointed to another attachment.

**Changes to our procedure.**

1. Before detaching, see where the Bundle is attached. That check exposes other attachments and supplies the `btgt_` ID that the delete call needs.
2. If a workspace target is the remaining route, decide whether the whole workspace should lose that attachment before deleting it.
3. Ask whether the channel is shared with another workspace, since sharing changes which Bundles apply in it.
4. Do not judge the outcome from a session that was open during the detach.